**Avoiding billed requests for token counts on Bedrock (Claude apps gateway)**

Getting an input token count can cost a billed model request, sent by the Claude apps gateway or by Claude Code, when one IAM permission is missing for an Amazon Bedrock upstream. With that permission in place on the foundation-model ARNs (`arn:aws:bedrock:*::foundation-model/anthropic.*` for the built-in catalog in US regions), the gateway is able to count input tokens. The action to add to the gateway principal's policy is `bedrock:CountTokens`.